**Reviewing a pull request for a long-running Claude API agent. What mid-session changes should I flag as prompt cache killers?**

Flag three kinds: edits to the system prompt, switches of model, and additions or removals of tools. Each one invalidates the prompt cache when made mid-session, so all three should stay fixed for the run. Every case has an alternative to suggest. New instructions can go in an appended `{"role": "system", ...}` message in `messages[]` on models that support it, or in a `<system-reminder>` text block in the user turn otherwise. Cheaper work can go to a subagent on the cheaper model while the main loop keeps its model. Changing tool needs can be met by tool search, which appends schemas instead of swapping them.